**Code review: a Python worker that serves `get_order_status`**

This Python SDK program is a worker for a self-hosted sandbox in Claude Managed Agents (beta). It serves one custom tool, a tool run by our code instead of by Anthropic.

```python
import asyncio
import os
from anthropic import AsyncAnthropic, beta_async_tool
from anthropic.lib.environments import EnvironmentWorker
from anthropic.lib.tools.agent_toolset import beta_agent_toolset_20260401


@beta_async_tool
async def get_order_status(order_id: str) -> str:
    """Look up an order in the internal fulfillment system by order ID."""
    return f"Order {order_id}: shipped"


async def main() -> None:
    key = os.environ["ANTHROPIC_ENVIRONMENT_KEY"]
    async with AsyncAnthropic(auth_token=key) as client:
        await EnvironmentWorker(
            client,
            environment_id=os.environ["ANTHROPIC_ENVIRONMENT_ID"],
            environment_key=key,
            workdir="/workspace",
            tools=lambda env: [*beta_agent_toolset_20260401(env), get_order_status],
        ).run()


asyncio.run(main())
```

**Credentials: approved.** The value of `ANTHROPIC_ENVIRONMENT_KEY` goes to `auth_token` on the client and to `environment_key` on the worker, and the ID comes from `ANTHROPIC_ENVIRONMENT_ID`. No Claude API key appears, and none is needed on this host, because the environment key is what authorizes posting custom tool results.

**Imports and tool list: approved.** `beta_async_tool` comes from `anthropic`, `EnvironmentWorker` from `anthropic.lib.environments`, and `beta_agent_toolset_20260401` from `anthropic.lib.tools.agent_toolset`. The lambda unpacks the built-in toolset and appends the decorated async function, so both are registered.

**Working directory: change requested.** Nothing here creates `/workspace`. The directory named in `workdir` must already exist at worker startup, so add its creation to the deployment.

**Agent declaration: please confirm.** The agent needs an entry with `type` set to `"custom"`, `name` set to `"get_order_status"`, a `description`, and an `input_schema` object whose `properties` define `order_id` as a string and whose `required` list is `["order_id"]`.